"Building Effective AI Agents: Architecture Patterns and Implementation Frameworks" is a guide that Anthropic published on claude.com. Its subject is enterprise AI transformation, and it presents strategies taken from two groups: Anthropic's customers and Anthropic's own internal teams. Anthropic describes these strategies as proven and offers them as a way for enterprises to accelerate that transformation. The page lists the guide as a 63-minute read.